**We're choosing between Claude Platform on AWS and Claude Models on Google Cloud (Anthropic managed), and everything we run lives in Terraform. Does the Anthropic provider cover more on one of them?**

Google Cloud covers three more types. These are listed for Claude Models on Google Cloud (Anthropic managed) and not for Claude Platform on AWS:

* the `anthropic_beta_deployment` resource, which sets up a Claude Managed Agents scheduled deployment and calls a beta API
* the `anthropic_rate_limits` data source
* the `anthropic_workspace_rate_limits` data source

Take those three away and the two platforms' lists of usable types match exactly. For your decision, search your configuration for these names. If none of them appears, the provider's type coverage gives you no reason to prefer either platform.